**Update Workspace response (Claude API)**

Update Workspace, `POST /v1/organizations/workspaces/{workspace_id}` in the Claude API, changes the settings of a Workspace and answers a successful call with HTTP 200 and a Workspace object. The example response holds eleven top-level fields:

```json
{
  "id": "wrkspc_01AbCdEfGhJkLmNpQrStUvWx",
  "archived_at": "2024-11-01T23:59:27.427722Z",
  "compartment_id": "f8a7b6c5-4d3e-4f1a-8b9c-0d1e2f3a4b5c",
  "created_at": "2024-10-30T23:58:27.427722Z",
  "data_residency": {
    "allowed_inference_geos": "unrestricted",
    "default_inference_geo": "global",
    "workspace_geo": "us"
  },
  "display_color": "#6C5BB9",
  "external_key_id": "ekey_01SDCCSbTxrXDpWc1phhtcfK",
  "name": "Workspace Name",
  "tags": {
    "env": "prod",
    "team": "platform"
  },
  "type": "workspace",
  "user_profile_id": "uprof_01SDCCSbTxrXDpWc1phhtcfK"
}
```

Several of these fields, including `name`, `tags` and `display_color`, share their names with the body parameters that the request can set.